Too much late-night chatting has Priya, a nursing student on Claude Free, looking for a break until exams are over. Her plan is to delete the account now and pick up her old study conversations next term. That plan would cost her those conversations.

Deleting a consumer Claude account (Free, Pro or Max) is permanent. After she clicks "Delete Account" under Settings > Account and completes the prompts, she will no longer have access to her saved chats. Account deletion therefore suits someone who is leaving for good and accepts losing that history. It does not work as a temporary pause.

If Priya expects to return to those pharmacology explanations, she can leave the account in place. If she does choose to delete it and wants her data, Anthropic recommends exporting it before deletion.